**Q: Can any developer self-grant the role for Claude Models on Google Cloud (Anthropic managed) from a terminal? Trying to get local dev going without filing a ticket.**

Only if you have permission to change the project's IAM policy. With that permission and the gcloud CLI installed, which local development requires, this command gives your own Google account `roles/claude.user`, the role needed to make calls:

```bash
gcloud projects add-iam-policy-binding my-project-id \
  --member="user:you@example.com" \
  --role="roles/claude.user"
```

Put your project ID in place of `my-project-id` and your Google account's email address in place of `you@example.com`. If you're unsure which project gcloud is currently using, check with this command:

```bash
gcloud config get-value project
```